A release manager at a fitness-coaching company is about to ship an iPhone app with live video classes built on Zoom's Video SDK. The developer copied several method names from notes written months ago, and the manager wonders whether those names are still right.

The Video SDK iOS 5-Minute Preflight Runbook in the Zoom plugin (part of Anthropic's knowledge-work-plugins repository) warns that SDK and API names can drift by version. It says to validate current names against the docs or raw docs before release.

The runbook points to these official docs:

- https://developers.zoom.us/docs/video-sdk/ios/
- https://marketplacefront.zoom.us/sdk/custom/ios/annotated.html

It also lists raw docs in the repository:

```
tools/zoom-crawler/raw-docs/developers.zoom.us/docs/video-sdk/ios/
tools/zoom-crawler/raw-docs/marketplacefront.zoom.us/sdk/video-sdk/ios/
```

The manager can have the developer compare each name against those references before approving the build.